**Answers at any hour, in any language**

Giving every customer a knowledgeable answer regardless of hour or language was one thing Anthropic's sales team wanted from a new inbound process. Letting customers purchase in the way they preferred, often with no sales rep involved, was another. A third was freeing reps for conversations in which their involvement can change the outcome. Carl Johnson, an Anthropic sales development leader, gave these as the motivations in his September 30, 2026 article on the buying agent that the team built on Claude Managed Agents.